**Q: I pinned `ANTHROPIC_DEFAULT_SONNET_MODEL` to Claude Sonnet 5.5, so I assume Claude Code's auto mode safety check runs on Sonnet 5.5 too?**

It doesn't, as of Claude Code 2.1.288. The client-side auto mode classifier was changed to ignore an `ANTHROPIC_DEFAULT_SONNET_MODEL` pin that names Claude Sonnet 5.5 or Opus 5.5, and it uses Claude Sonnet 5 instead.

Version 2.1.288 also improved how auto mode handles long conversations. When a conversation grows too long for the client-side safety classifier to review, it is now compacted. Previously that situation meant prompting for, or failing, every tool call.